Adaptive thinking, set with `thinking={"type": "adaptive"}` in the Python SDK, can be combined with one or several tool calls in the Messages API. Claude reasons between the calls and can keep that reasoning from one turn to the next. The application's job is to return the thinking blocks, the response blocks that carry the reasoning, unchanged and with empty ones included. They are required when tool results are returned. Appending the whole response, here stored in `first`, keeps them:

```python
messages.append({"role": "assistant", "content": first.content})
```